**Q: Who decides how much quality loss is too much once I've allowed a drop during Claude latency tuning?**

You do. With "Allow a quality drop" selected, `/claude-api latency-optimize` keeps faster changes even when they score lower on your eval, as a smaller model or a lower effort level might. It reports each change's eval score and time next to the current setup's score and time, so the trade is visible for every candidate. Then you pick what to apply. The current setup is timed beside the change in the same run, on the same tasks and from the same client, because latency varies with traffic load and time of day.